On a GitLab, Bitbucket, or Azure DevOps repository, Claude Code may show a message about signing in when you try to open a merge request or pull request with `/ship`. The instructions are in the message itself, so follow whatever steps it gives. You can recognize this kind of message by its opening words, which can be `Sign in to GitLab so` or `git gave Claude Code no sign-in for`.